**Dialogue: picking up a half-finished Claude CMEK setup in Azure**

Ines has taken over a customer-managed encryption key (CMEK) setup for Claude that a teammate left incomplete in Azure Key Vault. She asks Marek what is safe to repeat.

**Ines:** I ran `az ad sp create --id 8635ae1a-3e5d-44e8-a4ed-e0f614466f87` and it says the principal already exists.

**Marek:** Then skip creating it. In the Azure CLI you still need its `id`, so run `az ad sp show --id 8635ae1a-3e5d-44e8-a4ed-e0f614466f87 --query id -o tsv`. In the portal you'd simply continue, and confirm it under **Microsoft Entra ID > Enterprise applications** by clearing the default application-type filter and searching for `anthropic-cmek-client-us`.

**Ines:** The handover chat lists a different client ID.

**Marek:** Ignore it. That name and that client ID are Anthropic's multitenant application, and IDs or names from chat or email are never to be used.

**Ines:** There's also a key in the vault. Can I rerun `az keyvault key create` with its name?

**Marek:** That would add a new version to the existing key. A new key needs a name nothing else in the vault has. And if that key is RSA and already in use for CMEK, don't give it an AES version. Moving an existing key to AES isn't currently supported.

**Ines:** Could I just use the key as it stands?

**Marek:** If it's a supported type, yes, but add the tag `anthropic-org-<ORGANIZATION_UUID>=true` first, or verification fails. Use the lowercase organization UUID without `org_`, from platform.claude.com/settings/organization or from **Organization settings > Organization and access** in claude.ai.